**Q: I keep my projects in ClickUp and I've just started using Claude. Is there some way to connect the two, and what would I be able to do?**

Yes. The Claude marketplace on claude.com lists a ClickUp plugin, and its listing page has an "Add to Claude" link. According to the listing, the plugin lets you search, create and retrieve ClickUp tasks and documents, add comments, and track time. You do all of this through natural language commands, meaning that you describe what you want in ordinary words. You could, for example, ask to find a task, leave a comment or log time you spent working.